**Q: Two gaps at our plant, and I'm curious how quote-build copes with each: sometimes we have no Fusion access, and we've never compiled our own cutting data.**

The quote-build skill in the Claude for Manufacturing plugin has two paths involved here, a CAM path and a feature path. Without Autodesk Fusion, or without its Manufacturing workspace, the skill uses the feature path only, says so on the internal sheet, and claims no toolpath check.

Missing plant cutting data affects both paths. The CAM path runs on library feeds, labelled `fusion_default`, at rung 4, the first-principles rung at the bottom of the hours ladder. The feature path cannot time a cut without that data, so the operation concerned is rung 4.